During code review, a freelance developer argues that instructions are pointless now: since Claude is required to call the scoring function, the raw tweet can be sent alone. Basic prompt engineering is still recommended in the Claude API even when `tool_choice`, the parameter that controls tool selection, forces a particular tool. The prompt should state the task and wrap the input in XML tags. In the Python SDK, with `tools` containing the `print_sentiment_scores` definition:

```python
prompt = f"""
Analyze the sentiment in the following tweet:
<tweet>{query}</tweet>
"""
response = client.messages.create(
    model="claude-haiku-5-5",
    max_tokens=4096,
    tools=tools,
    tool_choice={"type": "tool", "name": "print_sentiment_scores"},
    messages=[{"role": "user", "content": prompt}],
)
```

The opening line names the job, and the `<tweet>` tags mark where the text to analyze begins and ends. Claude Haiku 5.5 accepts the forced setting, while Claude Opus 5.5, Claude Sonnet 5.5 and Claude Fable 5.1 respond with a 400.